**No customer-use organization in the Verification Portal**

*Need the second org for non-PHI traffic. Portal doesn't offer one. Now what?*

Ask your Anthropic account team. When you keep protected health information (PHI) out of Enterprise Frontier Safeguards (EFS) on Claude Platform, a second organization carries customer traffic without PHI while the current one keeps the PHI traffic and doesn't get EFS. There are two ways to obtain it: create or link it in the Verification Portal if the portal offers an organization for customer use, or go through the account team if it doesn't. Once you have accepted the terms, do the EFS setup and customer onboarding in that second organization.